**`MAX_IDLE_SECONDS` in a Python loop for Claude async tools**

`MAX_IDLE_SECONDS = 1800` caps at 30 minutes how long Anthropic's example Messages API loop waits after Claude ends its turn while a background call is running. The loop stores the response, waits for a running call to finish, and sends the late results. It ends if none finishes in time, or if no call was running.

```python
if not calls:
    add_response(response.content)
    late_results = take_finished(MAX_IDLE_SECONDS)
    if not late_results:
        return
    add_results(late_results)
    continue
```

`take_finished` waits up to the given seconds and collects finished results, while the two `add_` helpers write to `messages`.